After a product was retired, Deepak's team archived its workspace but left the ID in the list of workspaces that send traces to their collector. Nothing complained for weeks. Then Deepak tried to recreate the export from scratch, and the run failed.

The cause is a rule of the `anthropic_telemetry_destination` resource in the Anthropic Terraform provider, which describes an OpenTelemetry endpoint and the workspaces it covers. In the `workspace_ids` list of `workspaces.include` or `workspaces.exclude`, an archived workspace can't be added. An archived workspace that is already on the list can stay, which is why the leftover ID was tolerated. A replacement of the destination, however, fails until that workspace is removed from the configuration.

Deepak should delete the archived `wrkspc_...` ID from `workspace_ids` and then run the replacement again.